**What does the commit-validation hook in the example `code-quality` plugin do, and what triggers it?**

The `code-quality` plugin is the standard example in the plugin-structure skill of Anthropic's plugin-dev plugin, in the GitHub repository anthropics/claude-plugins-official. It ships a bash script, `hooks/scripts/validate-commit.sh`, which validates code quality before task completion. The plugin's `hooks/hooks.json` registers the script as a command under the `Stop` hook, using `${CLAUDE_PLUGIN_ROOT}` as a portable reference to the plugin's directory:

```json
"Stop": [
  {
    "matcher": ".*",
    "hooks": [
      {
        "type": "command",
        "command": "bash ${CLAUDE_PLUGIN_ROOT}/hooks/scripts/validate-commit.sh",
        "timeout": 45
      }
    ]
  }
]
```